# How to set network access for Cowork

These steps are for owners of Claude Team and Enterprise organizations where Chat and Cowork appear as separate options. Cowork respects the organization's current network egress permissions, meaning its rules for outbound network access, so review them before enabling Cowork.

1. **Review the current permissions.** Open **Organization settings > Capabilities** and find the network access settings under **Code execution**.
2. **Make any changes.** You might change the network access mode or add domains to the allowlist.
3. **Start a new conversation.** Cowork applies network settings at the moment a new session is created. A conversation that was active when you made the change keeps running without it, so a newly allowlisted domain takes effect only in a new conversation.
4. **Note what the permissions leave out.** Network egress permissions don't apply to web fetch, web search, artifacts, or MCPs, including Claude in Chrome. Tightening the allowlist doesn't restrict any of these.
5. **Turn off web search separately if you don't want it.** Its control is in **Organization settings > Capabilities**.
6. **Turn off Claude in Chrome separately if you don't want it.** Claude in Chrome lets Claude open websites in a member's own Chrome browser, and you can turn it off in **Organization settings**.

When you test a change, do so in a fresh conversation. Testing in a session that began earlier shows the old behavior, because that session received its network settings when it was created.